When a subscription cancellation fails, a person decides the next step, but only after two automated classifications. The first, performed by Claude, determines whether the agent really finished the job. If the work is incomplete, the agent then classifies the reason and hands off to a human in the loop. Chase Adams of Rocket Money described this process to Anthropic as the way the company handles agentic actions in Rowan, its financial assistant.